**Hid a plugin from Contractors, yet one contractor still has it**

*On Claude Enterprise I gave that group `not_available`. Doesn't the strictest setting apply?*

No, the most permissive group setting applies. An organization-owned plugin can hold one organization-wide installation setting plus one setting per role-based access control group. When a member belongs to one or more groups that hold a setting for the plugin, the member gets the highest of those settings in this ranking: `required`, `auto_install`, `available`, `not_available`. If your contractor is also in a Design group holding `auto_install`, that value beats `not_available`.

The organization-wide value goes only to members who are in no group holding a setting for the plugin. Review the plugin's settings with the Plugins API call `GET /v1/organizations/plugins/{plugin_id}/installation_settings`.